Shopping assistance for e-commerce was a role that Chatbase was working to give its AI agents when Anthropic wrote its case study, and Shopify integrations were the route it was expanding into. Anthropic used the example to argue that simple changes to instructions let the Claude-powered support platform fit different kinds of business need.